Devika freelances for two clients. One, a publishing house, has a Claude Enterprise organization. The other, a small startup, has a Claude Platform (Claude Console) organization. She wrote a tool that looks up plugin details for the publisher and hopes to reuse it for the startup.

The tool cannot carry over. It calls `GET /v1/organizations/plugins/{plugin_id}`, the Get Plugin endpoint of the Claude Plugins API, and the Plugins API is available to Claude Enterprise organizations only. Claude Platform (Claude Console) organizations do not have it.

Being on Enterprise is not sufficient in every case, either: the Plugins API is also unavailable to organizations with HIPAA readiness enabled. Before offering the tool to a new client, Devika therefore checks two things: that the organization is a Claude Enterprise one, and that HIPAA readiness is not enabled for it.